Replies written as sentences can be limited by tying them to material the builder owns. Claude draws only on that content, and before any reply is shown, the product checks it against the content using the citations feature, which can't be combined with structured outputs in one request. For non-promptable Claude offerings, where the product must restrict what end customers send, see, or both, this output guardrail is called "Use sources you control."